An environment value defined only in settings-file env stopped feeding Claude Code's managed MCP allowlist and denylist on July 24, 2026. From version 2.1.219, the value had to be present in the startup environment or in managed-settings env to be picked up. The change applied to the variable placeholders in those two lists, written in the form `${VAR}`.